**Q: Our team often ends a thread with "someone should fix this." Can we kick off Claude Code work straight from that conversation?**

Yes, that is what Claude Tag is for. When you mention `@Claude` in a channel or thread, Claude Tag spawns a cloud session, which makes it a good fit for starting tasks directly from a team conversation.

The work happens in that new cloud session, not in a session running on your own computer. Don't confuse this with the Claude Code feature called channels, a research preview. A Claude Code channel is an MCP server that pushes messages from non-Claude sources into a local session you already have running.